**I'm a bookkeeper trying to follow the handoff in restock. Which skill holds the PO, and what gets passed to accounts payable?**

Step 3 of the `restock` skill in Anthropic's Small Business plugin splits the work between two skills. `inventory-planner` keeps the approved purchase order (PO) itself, with its vendor, line items, quantities, prices, and expected date, and that document is the record of what was ordered. `ap-processor` does not take the PO. It is handed the vendor, the PO number, the total, the expected date, and the coding, meaning the account, class, and job the spend belongs to. From those it produces a coded memo filed against the vendor, so the price and quantity on the later bill can be checked against what was approved.